**Our Claude Opus 5 search agent has thinking disabled. Now and then a turn finishes cleanly with no tool executed, and subsequent turns go wrong too. What should I look for in the logs?**

Check the user-facing text of that turn for a tool call written out as text. With thinking disabled, Claude Opus 5 occasionally does this in place of emitting a structured `tool_use` block. The turn ends normally, and the call never runs. In an agentic loop the leaked text remains in the conversation history, which explains the trouble in later turns. Tool-heavy workloads such as search see it most. The primary fix is to re-enable thinking and manage token cost with a lower effort level.